To print just Claude's answer from a response that may or may not include thinking blocks, iterate over `response.content` and output `block.text` only when `block.type == "text"`. The Python SDK code below does this with Claude Opus 5.6 (`claude-opus-5-6`). The `thinking` argument requests adaptive thinking, which leaves the choice of whether and how much to reason to the model.

```python
client = anthropic.Anthropic()

prompt = "Why might a job that adds one month to today's date fail on some month ends?"

response = client.messages.create(
    model="claude-opus-5-6",
    max_tokens=16000,
    thinking={"type": "adaptive"},
    messages=[{"role": "user", "content": prompt}],
)

for block in response.content:
    if block.type == "text":
        print(block.text)
```